**`claude_data_live_sharing_enabled`**

This boolean in the Claude Compliance API's effective organization settings matches the admin setting "Live sharing", under "Data". It reports whether an editor can let viewers in the organization run a Data artifact's queries with the editor's connector access. Those viewers can see the results without their own access to the data source. Access Transparency or organization-wide zero data retention might block the feature even when the value is true. It is read with GET `/v1/compliance/organizations/{organization_id}/settings`.